Enterprise Frontier Safeguards (EFS) makes a customer's bucket a lasting commitment once it is in use. After a workspace uses the bucket, the platform, the business that sends the customer's traffic to Claude, can't delete the bucket's storage destination. The customer should therefore plan to keep three things: the bucket, the key if they hold one, and Anthropic's access to both of them.